**Can my agent start reading a long web page partway through?**

*I'm building with the Python Agent SDK, and some pages my agent fetches have a big block at the top that I don't care about. Is there any way to skip ahead?*

Yes. Claude's built-in `WebFetch` tool accepts an optional integer called `offset`, which is how many characters to skip from the beginning of the page. You need Python Agent SDK 0.2.164 or later for that field. The other two inputs are strings: `url` is the address to fetch, and `prompt` is the instruction that gets run against whatever comes back. A call that skips the first 5,000 characters has this input:

```python
{
    "url": "https://example.com/changelog",
    "prompt": "Summarize the breaking changes",
    "offset": 5000,
}
```